Plugin hooks can go on running in a Claude Desktop SSH remote session after an administrator has blocked them, or after the plugin was turned off or removed on the device. The way to be sure that they have stopped is to end the session's Claude Code engine on the host. Only sessions started after the change pick it up when the changed Claude Code managed setting is `disableSideloadFlags` on the host, or `disableAllHooks` or `allowManagedHooksOnly` on the device.